**When Claude Code translates a model ID by itself**

Lucía, a data engineer at a retailer, passes plain Anthropic model IDs to Claude Code and has never written a mapping to provider IDs. On Amazon Bedrock this works. After her team starts using Mantle, she wonders whether every model version will still be translated.

On Amazon Bedrock, Google Cloud's Agent Platform, and Mantle, Claude Code resolves an Anthropic model ID to a provider-specific ID on its own when the provider supports that model version. No entry is needed in `modelOverrides`, the setting that maps Anthropic model IDs to provider strings.

Mantle supports only a subset of versions. For an ID outside that subset, Claude Code sends the raw ID to Mantle without mapping it. If Lucía needs a different string sent, she adds a `modelOverrides` entry in her settings file with the Anthropic model ID as the key and that string as the value.